The `tunnel-gateway` image runs both the setup component and `mcp-proxy` (the stack's own proxy) in a Claude Enterprise MCP tunnel. Behind a forward proxy that intercepts TLS, it needs that proxy's certificate authority (CA) whenever the install uses a setup token, under either inspection choice: "Exempt the tunnel client" or "Inspect all connections". An install with your own certificates and no setup token doesn't need the CA in this image. Because the trust lets the forward proxy read tokens, add it only where required.